**Q: Am I right that the Data Engineering plugin can reach Airflow's API through MCP, and not only through its skills?**

Yes. Alongside its 30-plus skills, the Data Engineering plugin in the Claude plugin marketplace bundles an MCP server for Apache Airflow. The listing describes it as "an MCP server for full Airflow REST API access," meaning the whole Airflow REST API is reachable through it rather than a chosen subset. The MCP server is listed separately from the plugin's `af` command-line tool, which is the way to work with Airflow instances from a terminal.